Sorting vacation photos into broad categories may not need fine detail, whereas reading a dense document, understanding a screenshot or driving computer use benefits from it. On a high-resolution model such as Claude Opus 5.6, that detail can mean up to about triple the visual tokens (28×28-pixel patches) that a standard-tier model such as Claude Haiku 4.5 spends on the same file. For work that can do without it, the remedy is downsampling before sending. Pre-upload resizing also keeps latency low and makes coordinate-based workflows simpler.